Get chat messages, through its `files` entries, can show the Microsoft Purview sensitivity labels of files in claude.ai chats, and Get file metadata can do the same. Both Compliance API endpoints treat project files differently: for those, `purview_sensitivity_labels` is always absent or `null`. That gap does not prove the file is unlabeled. A file without the field can still have a label, and the Activity Feed might show it. Label reporting is in beta for Claude Enterprise organizations.